**Values to collect before writing Terraform for the Claude API**

Two identifiers are worth having ready when you start a configuration for the Anthropic Terraform provider. First, get your organization's ID, either by running `ant auth status` or from https://platform.claude.com/settings/organization in the Claude Console. It goes in `organization_id`, which no Claude API provider block can leave out. Second, if you want the workspace checked too, copy its `wrkspc_...` ID from https://platform.claude.com/settings/workspaces into `workspace_id`, which you may skip. Blocks for cloud platforms use other arguments.

```hcl
provider "anthropic" {
  organization_id = "00000000-0000-0000-0000-000000000000" # required
  workspace_id    = "wrkspc_00000000000000000000000"       # optional
}
```